**I'm writing the error handler for plugin uploads. Can I treat every `5xx` as "nothing saved, resend"?**

No. For a single Plugins API upload request (Create a plugin or Create a version), a `503` with `error_code: "registration_pending"` means the upload was stored. Any other `5xx`, or no response at all, means it might have been, so find out before resending.

The statuses that mean nothing was stored are `400`, `401`, `403`, `413` and `429`. Fix the cause for the first four. For `429`, wait the time in `retry-after` and send the upload again.

These meanings hold per request. The SDK retries by default, so one call can send several requests, and an earlier one might have stored the upload.